**Q: I've got an OAuth authorization flow drafted for an MCP server and would like a second look. What does mcp-oauth-connection-review actually go through?**

The mcp-oauth-connection-review skill belongs to the MCP Connections - Automations.app plugin, made by Automations.app, and it either plans an MCP OAuth authorization flow or reviews one, so a drafted flow like yours fits. Its Claude marketplace listing names four things that it uses. The first is metadata, for both the resource and the authorization server. Issuer/resource binding comes second, followed by PKCE. Explicit account selection completes the list. If you had no draft yet, the same skill could be used for planning the flow with those same elements.